Comparing whole request bodies by eye is how the developer of a screenplay-feedback tool on Claude Fable 5.2 hunts for the turn where the history changed. Each body runs to pages, and the API's diagnostic header is often missing.

A client-side digest replaces the reading. Preserved thinking binds every `thinking` block to three parts of the request, so the tool hashes exactly those: the canonical `system`, the `tools` keyed by name, and `messages` up to each replayed thinking block. It logs the hashes with every request. When a hash differs from its value earlier in the same conversation, that request is the one after the edit.

The digest uses only what the tool itself sent, so it works without the `anthropic-thinking-prefix-mismatch` header. That header is unpublished, may change or stop without notice, can be missed on streamed responses, and is not guaranteed to pass through a partner cloud's proxy.